A data analyst joins a company whose tables, files and business definitions are recorded in Informatica Intelligent Data Management Cloud. She works with Claude and wants to ask it what data exists and whether that data is approved for use.

The Claude marketplace lists a plugin called Informatica for this purpose. Its listing describes it as "Governed catalog discovery for Informatica Intelligent Data Management Cloud" and marks the catalog with the abbreviation CDGC. Catalog discovery here means finding data assets across the enterprise catalog and checking their ownership, certification, sensitivity and applicable policy.

Her company needs an Informatica IDMC tenant and the Informatica Catalog Discovery connector. With both in place, she can ask in plain language, for example: "Find certified tables with customer revenue data and tell me who owns them".